Workflow run limits in Claude Managed Agents (beta) are set by the server, and they are not configurable. A workflow run is one execution of a dynamic workflow that an agent starts for work with many pieces, spread across threads. Each thread is a context-isolated event stream with its own conversation history. The concurrency limit today is 64 threads working at once in one run. After a run reaches that count, it creates no more threads until one finishes. The API doesn't promise the number 64.